A chess-coaching app should recall each player's favorite openings from one lesson to the next. The developer may switch from `claude-opus-5-5` to `claude-haiku-5-5` later, and wants to know whether recall would still work and who decides how long the notes are kept.

The memory tool on Claude Platform fits. It lets Claude store and retrieve files across conversations, is stable, and is available on every model through the Messages API (`/v1/messages` with the `memory` tool), so a model change doesn't remove it.

Storage is client-side: Claude requests file operations, the application runs them on its own infrastructure, and the developer controls data retention for those files.

On data handling, the memory tool is eligible for HIPAA readiness and for zero data retention. The zero data retention eligibility has an exception: restrictions apply to Covered Models.